Dmitri administers research agents for a market-analysis firm. His script builds each agent's list of permitted websites from addresses that analysts copy out of their browsers, such as "https://docs.example.com/guide". For teams with no restrictions, it sends an empty list.

Both habits break the rules of the `web_fetch` override in Managed Agents. Entries in `allowed_domains` or `blocked_domains` must be plain hostnames like "docs.example.com", with no scheme, port or path. Each list takes at most 64 entries. An empty list is rejected, so the script should omit the field instead.

```json
{
  "type": "agent_toolset_20260401",
  "configs": [
    {"name": "web_fetch", "allowed_domains": ["docs.example.com"]}
  ]
}
```

Only one of the two fields may be used, because they cannot be combined. Dmitri's script posts this `tools` entry to the Claude API's beta Create Agent endpoint (`POST /v1/agents`), sending `managed-agents-2026-04-01` in the `anthropic-beta` header.